**Q: My Python loop over Claude org rate limits crashes on `', '.join(entry.models)`. What does a correct version look like?**

The crash comes from entries that aren't model groups, where `models` is null. Test the field before joining it. Here is a full listing using the Rate Limits API in Anthropic's Python SDK:

```python
import anthropic

client = anthropic.Anthropic()

for entry in client.organization.rate_limits.list():
    models = f" ({', '.join(entry.models)})" if entry.models else ""
    print(f"{entry.group.type}{models}")
    for limit in entry.limits:
        print(f"  {limit.type}: {limit.value}")
```

Put your Admin API key in the `ANTHROPIC_API_KEY` environment variable first; the SDK's default client reads it from there, and so does the CLI. The `for` loop fetches more pages automatically. `entry.group.type` names the kind of rate limit group, and each item in `entry.limits` supplies a limiter name in `limit.type` and its configured number in `limit.value`.